To see which hosts a Claude Tag Bundle allows and which it blocks, an organization can request the Bundle's list of domain entries through the Claude API. The results are sorted by `created_at`, with the newest entry first and older ones after it. The endpoint that returns this list is List Bundle Domains, one of the beta organization endpoints for Claude Tag.